**`claude-mythos-5-1` and `claude-fable-5-1`: audience and retention terms**

`claude-mythos-5-1` identifies Claude Mythos 5.1, which launched on September 1, 2026 for Project Glasswing participants. `claude-fable-5-1` identifies Claude Fable 5.1, released the same day as the successor to Claude Fable 5 for long-running agentic coding, knowledge work, and research. The two models share a data condition with Claude Fable 5: they require 30-day data retention. Neither can be used under zero data retention unless Anthropic expressly authorizes it.